At 511 tokens a prompt is one token short of being cacheable on `claude-opus-5`, and at 512 it qualifies. Once cached, its tokens cost a tenth of the $5 per million base input price when read back, or $0.50 per million. That fraction should not be carried over to other Claude models, whose read rates can differ. The 512-token figure is Claude Opus 5's minimum cacheable prompt length for prompt caching.